# Design note: session detail and its limits in smart reports

Smart reports on Claude Enterprise move between two levels, the group and the single session. Some sessions appear at both levels, and others contribute only to the first.

**Building the groups.** Claude takes a sample of transcripts from the scope selected for the report. It clusters them into workstreams and output types, assigns spend to each group, and writes up its findings.

**Opening a group.** The charts are all interactive. A click on a workstream reveals the sessions it contains, ordered by cost. For each session the report gives the date, the product used, the output type, and a summary one paragraph long.

**Where detail is withheld.** Sessions that Claude identifies as involving restricted topics are handled differently. They are used only for aggregate analysis, and the report includes no summaries for them. Personal conversations belong to this group and carry an additional limit: the report doesn't include their individual sessions or names. A reader should not expect to find a personal conversation by clicking through a workstream.

| Kind of session | Use in the report |
|---|---|
| Ordinary session | Grouped, and listed with a summary |
| Restricted topic | Aggregate analysis only, no summary |
| Personal conversation | Aggregate analysis only, with no summary, individual session, or name |

**Removing a report.** Deletion applies to the report as a whole, and Admins can delete any smart report.